**Quick check: the agent skill in Neon's Claude marketplace plugin is called neon-postgres, correct?**

Yes. The Neon plugin's listing in the Claude marketplace names `neon-postgres` as the agent skill used to manage Neon projects and databases. That skill is one of two pieces credited with the job, and the other is the Neon MCP Server, Neon's Model Context Protocol server. The description reads in full: "Manage your Neon projects and databases with the neon-postgres agent skill and the Neon MCP Server." Note that the stated scope takes in Neon projects as well as databases, although the skill's name mentions only Postgres.